**Right number, wrong unit: Claude reading a gauge**

Claude can read the number on a dial correctly and still attach the wrong unit. Shown a speedometer at 140 miles/hour with no examples in the prompt, it reported 140 kilometers/hour. The remedy was few-shot prompting, meaning that solved examples were placed before the question, here readings of 70 and 100 miles per hour. This case is the speedometer demonstration in the Claude Cookbook's vision best-practices notebook, published May 8, 2024, which sets its model to `claude-opus-5-5`.